**Q: My hand-written Python tool loop got `stop_reason` `"pause_turn"` from the Claude API. I assume it's waiting for a tool result from me?**

No tool result is needed. The `pause_turn` value tells you that a server-side tool hit its iteration limit. To carry on, add the paused response to the history as an assistant turn and send the request again:

```python
# inside the while True loop, after response = stream.get_final_message()
if response.stop_reason == "pause_turn":
    messages.append({"role": "assistant", "content": response.content})
    continue
```

The `continue` returns to the top of the loop, where `client.messages.stream()` goes out with the extended `messages`. Put this check ahead of the code that executes your own tools, so the paused turn never reaches it. If you use the Python tool runner instead, it resumes `pause_turn` itself from `anthropic` 1.1.0.